# Worked Example: Installing tau2-bench with `uv` on Windows

Suppose an attendee of Anthropic's "Picking the Right Model" workshop has no eval of their own and installs tau2-bench, Sierra's benchmark for agentic tool use, on a Windows machine with `uv`. They run `uv sync`, and resolution fails on `livekit-agents`.

**Diagnosis.** The workshop's τ-bench setup guide lists this gotcha: `livekit-agents>=1.5.0` has no win32 resolution. The attendee never asked for voice features, but that does not matter to `uv`. Its lock is universal, spanning the whole `requires-python` range and every optional extra, so a bad dependency in an extra nobody plans to install still stops the sync.

**Is the extra needed?** The attendee wants to run the airline smoke test, which needs only the base install. None of `voice`, `knowledge`, `gym` or `experiments` is required for it.

**Fix.** Following the guide's mitigation, the attendee drops the `voice` extra:

1. Delete the `voice` extra block from the local `pyproject.toml`, and remove it from the `all = [...]` meta-extra.
2. Delete `uv.lock`, which is stale now that `pyproject.toml` has changed.
3. Run the sync again.

```bash
uv sync
```

**Afterwards.** The attendee leaves these changes uncommitted, because the guide treats them as local workarounds and not upstream fixes.

**If it keeps failing.** The guide's recommended fallback is to leave `uv` for plain pip, which is much more forgiving:

```bash
python3 -m venv .venv
source .venv/bin/activate
pip install -e .
```